**Traffic that no conversion makes replayable on Claude Fable 5.2**

Most incompatible request shapes in a capture can be converted before replay, but two kinds always end in a 400 on Claude Fable 5.2. For those, the count of `thinking` blocks invalidated by history edits is taken on the traffic's current model, if that model runs the preserved-thinking check. One kind uses an advisor that is neither `claude-mythos-5-2` nor `claude-fable-5-2`. The other includes the `computer_20251124` tool and runs somewhere other than Amazon Bedrock.